A cloud engineer, Hana, works at a retailer that uses Claude Platform on AWS. She pasted a curl command written for `api.anthropic.com` with a bearer key, then realized her setup uses AWS credentials.

On Claude Platform on AWS, List Models lives at a regional host, and the request is signed with AWS SigV4:

```bash
curl https://aws-external-anthropic.$AWS_REGION.api.aws/v1/models \
    -H 'anthropic-version: 2026-10-21' \
    --aws-sigv4 "aws:amz:$AWS_REGION:aws-external-anthropic" \
    --user "$AWS_ACCESS_KEY_ID:$AWS_SECRET_ACCESS_KEY" \
    -H "x-amz-security-token: $AWS_SESSION_TOKEN" \
    -H "anthropic-workspace-id: $ANTHROPIC_AWS_WORKSPACE_ID"
```

The region appears twice, in the URL and in the `--aws-sigv4` string, which ends with `aws-external-anthropic`. Her access key ID and secret key go in `--user`, joined by a colon. The session token travels in the `x-amz-security-token` header, and the workspace ID in `anthropic-workspace-id`.